**After setting `sessionStatusLine`**

Setting `sessionStatusLine`, the key that turns on the status line in Claude Desktop on third-party (3P) version 4.4212.0 or later, is followed by a restart and a check. Quit Claude Desktop and reopen it. Then either open an existing session, or start a new session and send a message. The status line, which is the organization's own line of text, appears above the message box.